**Reading Anthropic's latency notebook, I noticed the client is created with retries off. Isn't that a mistake? What if a call fails?**

It is deliberate. The Claude Cookbook notebook "Latency Optimization on the Claude API" creates its Python SDK client like this:

```python
import anthropic

client = anthropic.Anthropic(max_retries=0)
```

Setting `max_retries=0` turns off the SDK's retries so that the notebook's own timing function, `timed_stream()`, can retry outside the timing. Retries still happen, but the notebook's code handles them, and they fall outside the window being measured. The setting serves the notebook's purpose of timing Claude API calls.